`503` is the retryable outcome of a Slack channel removal in the Claude Tag API, a beta limited to Claude Enterprise organizations. The API returns it when it can't read the settings that it needs to check whether Claude is on. Nothing is removed, so send the same request again. There is no need to clear out the channel's plugins, skills, or channel managers before retrying, since none of those stop a removal.